Installing packages from PyPI is not enough to run the Claude Cookbook's MongoDB Atlas notebook for Claude Managed Agents. It imports `utilities.py` and the `mongodb_on_cma/` package that sit beside it, which means working from a clone of the repo. The third-party Python needs are these: driving Managed Agents via the beta `client.beta.*` calls (`anthropic`), reaching MongoDB from the host (`pymongo`), and signing and verifying AP2 mandates (`cryptography` plus `pyjwt`). One command covers them, along with `python-dotenv`:

```
%pip install -q "anthropic>=2.0.0" pymongo python-dotenv cryptography pyjwt
```